A finance analyst notices that last year's completed project has disappeared from the memory file he usually opens, and he needs its details for a retrospective. The information should still exist. Under the memory-management skill in Anthropic's productivity plugin, historical or stale information is removed from `CLAUDE.md` but kept in the `memory/` directory, not deleted. `CLAUDE.md` is the hot cache, a working-memory file held under about 100 lines and limited to frequent contacts, common terms and active projects, so finished work does not stay in it. The `memory/` directory is the full storage and supports unlimited scale. The analyst can look for the project in `memory/glossary.md` and in its own file at `memory/projects/{name}.md`, the two places where the skill stores projects.